At a game studio, a tools engineer keeps pasting the same model name, instructions and tool list into every script that generates build utilities. He would prefer to describe the assistant as a single object and refer to it by ID.

Claude Managed Agents (beta) has a resource for this: the agent, which defines the model, the system prompt and the available tools. In the Python SDK it is created like so:

```python
from anthropic import Anthropic

client = Anthropic()

agent = client.beta.agents.create(
    name="Coding Assistant",
    model="claude-opus-5-6",
    system="You are a helpful coding assistant. Write clean, well-documented code.",
    tools=[{"type": "agent_toolset_20260401"}],
)

print(f"Agent ID: {agent.id}, version: {agent.version}")
```

The tool type `agent_toolset_20260401` supplies the prebuilt agent tools. The returned object exposes `agent.id` and `agent.version`. The ID is what the engineer passes when starting a session, which is a running instance of the agent.